**Two organizations in one project-filtered call**

*Question:* Our parent organization has two orgs under it. I'd like one Compliance API call that passes both in `organization_ids[]` along with my project list. Allowed?

*Answer:* It isn't. On `GET /v1/compliance/apps/sessions/remote`, the Claude Compliance API's list of cloud-run sessions, the `project_ids[]` filter needs exactly one `organization_ids[]` value. It also cannot appear together with `user_ids[]`. Breaking either rule returns a 400 `invalid_request_error` with one of these messages:

```text
project_ids[] requires exactly one organization_ids[] value.
project_ids[] cannot be combined with user_ids[].
```

Send a separate request per organization, each with a single `organization_ids[]` value and no `user_ids[]`. Because the rule says exactly one, leaving `organization_ids[]` out of a project-filtered request breaks it too.